The earnings-preview skill in Anthropic's anthropics/financial-services repository is organized as a workflow of five numbered steps. Step 1 is Gather Context, Step 2 is Key Metrics Framework, Step 3 is Scenario Analysis, Step 4 is Catalyst Checklist, and Step 5 is Output. Claude works through them in preparation for a company's quarterly earnings report, and the last step produces a one-page earnings preview. The skill is part of the earnings-reviewer agent plugin.